A real estate assistant trusts links from its listings lookup tool. After a teammate renames that tool to `find_listings`, requests start failing.

The Claude Messages API web fetch tool has a `url_sources` parameter whose filters decide which tools' results may supply fetchable URLs. A filter lists tools as `tool_reference` objects, and each name must match a tool in the request's `tools` array: a client tool for `client_tool_results`, a server tool for `server_tool_results`. A mismatch makes the request fail with an error, so the filter needs the new name:

```json
{
  "type": "web_fetch_20260318",
  "name": "web_fetch",
  "url_sources": {
    "client_tool_results": {
      "type": "only",
      "tools": [{ "type": "tool_reference", "name": "find_listings" }]
    }
  }
}
```

The filter type matters as the team adds tools. A tool added to `tools` later counts as a source under `"except"` and does not under `"only"`. The parameter also works with `web_fetch_20250910`, `web_fetch_20260209` and `web_fetch_20260309`.